StudyFetch, an AI-native learning platform, used Claude's tool use, the ability to interact with external tools and APIs, to power Spark.E, its personalized AI tutor. Anthropic's May 30, 2024 announcement of tool use for the Claude 3 models said StudyFetch had integrated tools to track student progress, navigate course materials and lectures, and create interactive user interfaces.